**Hook fires twice since I made a plugin**

*My lint hook executes two times per edit. Started right after I copied it into my Claude Code plugin. Why?*

Check whether the hook is still in your settings file as well. A plugin's skills and agents receive the plugin name as a prefix, as in `/my-plugin:deploy`, but hooks get no prefix. When the same hook appears in both your settings file (`.claude/settings.json` or `.claude/settings.local.json`) and the plugin's `hooks/hooks.json`, Claude Code runs it twice each time its event fires.

Deleting the `hooks` object from the settings file ends the duplication. Wait to do so until the plugin loads without the `--plugin-dir` flag, and leave it in place if you also work where a repository plugin doesn't load, such as a `claude -p` run in a never-trusted CI checkout.